The research-agent server in Anthropic's claude-cookbooks repository (`claude_agent_sdk/hosting/`) does not self-terminate. Under the lifecycle rule in its interface contract, the orchestrator, meaning whatever runs and manages the containers, is responsible for killing idle ones. All three deployment tiers of the example, local Docker, Modal and Kubernetes, conform to that contract.